**Q: Bare-bones self-hosted Claude Managed Agents server: no MCP, no SSO, no telemetry. What does it still dial out to?**

The server connects only to a defined list of destinations, and four entries on that list form the core:

- Your inference provider, the service that answers model calls (the Claude API by default)
- The server's database
- The services that issue the server's credential for model calls, if it gets that credential from a service
- A cloud provider's service for listing models, if your inference provider lists its models on a separate service

The last two are conditional, so they may not apply to your deployment. This list describes the server only. Workers, the programs that run the agent's shell and file tools, have their own network access.